**Decision guide: the minimum Anthropic C# SDK version for administration and reporting**

Organizations that manage Claude from .NET code can choose a minimum version of the Anthropic C# SDK by matching the task to the release that added it.

**You want to list projects in the new projects experience.** Version 13.17.0 (2026-12-03) added that analytics list, in beta. It also introduced the error code `organization_url_fetch_disabled` and made the structured output method `Parsed()` parse its text once.

**You want skills analytics that include a plugin ID, or workspaces narrowed by user profile.** Choose 13.18.0 (2026-12-07). It put `plugin_id` in organization skills analytics and a `user_profile_ids` filter on listing workspaces. Workspaces also got the `storage_capacity_reached` error code.

**You want to work with connectors, the IP allowlist or Claude Tag Bundles.** Choose 13.19.0 (2026-12-09). The Admin API gained Connectors, Connector Requests and Connector Request Blocks. That release also supported reading and replacing the IP allowlist, and supplied endpoints for Claude Tag Bundle repositories and plugins.

**You want usage or cost broken down by Project.** Choose 13.20.0 (2026-12-10). The usage and cost reports became filterable and groupable both by claude.ai Project and by Project tag, and the Admin API gained support for Project tags.

**You want delivery health for traces on telemetry destinations.** Version 13.20.0 added `delivery_health.traces` to beta telemetry destinations. It also allocated less when deserializing models and when streaming on .NET Framework.

A dashboard that combines connector management with cost per Project tag needs 13.20.0, the later of the two releases involved.